YMCA South Australia chose Claude partly on values alignment. The nonprofit handles sensitive data across children's services, health programs and employment records. Not all of that data touches AI tools, but the organization needed confidence that its AI platform had a governance framework matching its own obligations. Devan Seamans, Head of Marketing and Technology, said: "Anthropic's approach to safety and the enterprise controls they've invested in gave us confidence to build on the platform."